Marta maintains a command-line backup tool written in Rust and has started using Claude Code, Anthropic's coding assistant, for her daily work. She wonders whether anything can give it a real understanding of her code's structure, the kind her editor has.

The Claude plugin marketplace lists a plugin for this purpose, Rust Analyzer LSP. It integrates rust-analyzer, the official Rust language server, with Claude Code. A language server is a program that analyses source code and answers questions about it for another tool. The listing describes the result as code intelligence and analysis for Rust projects and summarises the plugin as "Rust language server for code intelligence and analysis". To add it, Marta looks for Rust Analyzer LSP in the marketplace on claude.com.